"Why waste tuning effort on cases that already pass?" reasons the developer of a subtitle translator on the Claude API, and he fills his eval's train slice with the lowest-scoring clips.

Hand-picking the train slice from the worst-scoring cases guarantees two problems. First, the hillclimb analyzer, which looks at train cases and produces fixes, only ever sees pathological cases. Its fixes target the tail rather than the population of clips the translator handles. Second, selecting on low baseline scores brings regression to the mean: those cases "improve" on re-run by chance alone, so part of any train gain is not earned by the prompt.

He should draw the train/test split at random, stratified by `tags[0]` (each case's first tag), and never by baseline score. The analyzer can still focus on the failing clips inside that random train set.